An IT administrator at a university sees "First revision released on or after 2027-07-28" next to a Model Context Protocol (MCP) feature that his team's tools rely on. He drafts a calendar entry titled "feature disappears" for that day.

The title overstates things. That entry in the MCP Deprecated Features registry is the feature's "earliest removal," and it marks only the point when a Deprecated feature becomes eligible to be removed from the specification. Whether it is actually removed then is decided by the Core Maintainers during release preparation, and removal may come later.

A more accurate calendar entry would read "eligible for removal from here on." The point still matters for planning, because the MCP specification says existing implementations SHOULD migrate before a feature's earliest removal, even though the actual removal may follow later.